# Pocket Reference: Claude Tag Bundle Calls in the Python SDK

**Scope.** Bundles are named sets of access, with optional instructions, that Claude uses in Slack. The Claude Tag API that manages them is in beta, carries the header `experimental-claude-tag-2026-10-21`, and serves Claude Enterprise organizations only. The Python methods sit under `client.beta.organization.claude_tag.bundles`.

```python
client = anthropic.Anthropic()
```

**Print every Bundle.** This shows each `capp_` ID beside its name, newest first. Iteration retrieves extra pages automatically.

```python
bundles = client.beta.organization.claude_tag.bundles.list()
for bundle in bundles:
    print(f"{bundle.id}: {bundle.display_name}")
```

**Attach to one channel.** Supply the channel's `slch_` ID, never Slack's own channel ID. People in the channel can then use the Bundle through Claude, which is why sensitive Bundles are for private channels only.

```python
client.beta.organization.claude_tag.bundles.targets.create(
    "capp_011CZkZjLP1cWxj5EtMmdgbq",
    target={
        "type": "slack_channel",
        "slack_channel_id": "slch_011CZkZmRt4vNq8sHbYw2KdX",
    },
)
```

**Attach to a workspace.** List Slack Workspaces provides the `slws_` ID. The Bundle then applies to that workspace's channels too, public ones included.

```python
client.beta.organization.claude_tag.bundles.targets.create(
    "capp_011CZkZjLP1cWxj5EtMmdgbq",
    target={
        "type": "slack_workspace",
        "slack_workspace_id": "slws_011CZkZnWa7xPc3uJfZe5LgT",
    },
)
```

**When to skip these calls.**

| Your situation | Use instead |
|---|---|
| You want instructions for just one Slack channel or workspace | Change Claude Tag settings |
| You already work in Terraform | Manage Claude Tag with Terraform |